A header row that stays visible while you scroll comes from table recognition in Claude Sheets: a block with a header row that it identifies as a table also gets a table look. Freezing, grouping, moving, or resizing a row or column starts with a right-click on its number or letter. Merging is done with "Merge cells" in the right-click menu of selected cells, and currency, percentage, or date display is set through the toolbar's "Number format." Claude Sheets is Claude's built-in spreadsheet, in beta on Pro, Max, Ultra, Team, and Enterprise plans.